Charges for the web search tool on the Claude API combine a search fee with token costs. The fee is $10 USD per 1,000 searches. On top of it, content generated by the searches is billed at standard token rates, with search results counted as input tokens. For 400 successful searches, the fee portion comes to $4 USD, and the tokens are added to that amount. Searches that end in an error carry no search fee.